# Questions from a new administrator about replacing Admin API keys

An Admin API key lets a program manage a Claude organization. Claude Console organizations use a Console Admin API key, and Claude Enterprise organizations use an Enterprise Admin API key.

**I inherited a key and want a fresh one. What comes first?**
Begin by creating the new key. Use the creation steps that match your organization: the Claude Console steps or the Claude Enterprise steps. For Claude Enterprise, you need the primary owner or organization owner role, and an organization owner can select only Compliance API scopes.

**The inherited key reads our sister organizations too. Does that change anything?**
Yes. Its replacement is created on the API keys page of admin.claude.com, under **Identity and access**. That route is open only when your parent organization is enrolled in Centralized Management and includes a Claude Enterprise organization. Without that, make a separate key in every organization.

**What if that key has the `read:org_audit` scope?**
On admin.claude.com, select `read:compliance_activities`, `read:compliance_user_data`, `read:compliance_org_data`, and `read:rbac_groups` instead. Reading members, invites, or custom roles also takes a `read:members` key in each organization.

**My program works with the new key. Where do I remove an old Console Admin API key?**
Go to https://platform.claude.com/keys/admin-keys, the Admin keys page in the Claude Console, and delete it there.

**And an old Enterprise Admin API key?**
That one is removed in claude.ai, on the API settings page. Select **API** under **Organization settings**, or open https://claude.ai/admin-settings/api-access directly.